`NOT CONNECTED` is the subagent return that triggers the Connector Placeholder Convention in the estate-and-tax-brief skill of Anthropic's Claude for Financial Advisors plugin. The manual-fallback offer to the advisor is made by Claude, not by the subagent. The read is never retried by re-dispatching the same extractor, since a system that wasn't reachable when the reads fired would return `NOT CONNECTED` again at the same cost. If the advisor connects that system later in the conversation, the skill treats it as a fresh request rather than a retry.